Claude Cowork saves its remote sessions, which are in beta, to the user's Claude account, together with the files from those sessions. Anthropic's claude.com changelog entry of July 7, 2026 gives the consequence: the user can pick a session up on any device. The same entry announced that Cowork runs on web and mobile as well as on desktop.